If an agent in a Claude Managed Agents session (beta) looks for a mounted file at `/data.csv`, it is looking in the wrong place. The file sits at `/mnt/session/uploads/data.csv` in the sandbox. The shorter form is only the value given for `mount_path` in the file's resource entry, and the platform roots that value under `/mnt/session/uploads`. Use the full path when telling the agent where to read.